Net payout is the figure that the month-end-prep skill in Anthropic's small-business plugin tells Claude to use when comparing PayPal to a QuickBooks bank deposit. It comes from the PayPal settlement report as `transaction_info.transaction_amount.value` minus `transaction_info.fee_amount.value`. If the delta between that figure and the deposit is under USD 0.50 after the fee adjustment, Claude marks the item RECONCILED.